**Decision guide: which Anthropic data deletion guidance applies to you?**

Anthropic divides its products into commercial and consumer groups, and its guidance on deleting data follows that division. Identify your group first, because the guidance written for Claude Team and Enterprise plans concerns commercial products and does not cover consumer ones.

**You use Claude on a Team or Enterprise plan.** The commercial guidance applies. Commercial products include Claude for Work and the Anthropic API.

**You send data through the Anthropic API.** The API is also a commercial product. Anthropic publishes additional material specifically on deleting data sent via the API, so consult that for API traffic.

**You use Claude Free, Pro or Max.** These are consumer products. Their data deletion is covered by separate guidance, and the Team and Enterprise explanation is the wrong one to rely on.

**You use Claude Code.** Check the plan of the account. When an account on Claude Free, Pro or Max uses Claude Code, that use falls under the consumer products and follows the consumer guidance.

**Your organization wants to decide how long its data is kept.** Look at which commercial plan it has. Customers on the Enterprise plan can set custom retention timelines, meaning periods that the organization chooses for retaining its data. Anthropic states this capability for Enterprise plan customers, so an organization on the Team plan should not assume that it has the same option.